The ToolUniverse integration, a desktop extension for the Claude Desktop App that gives Claude 600+ vetted scientific tools, is aimed in part at government and regulatory agencies. For these users its intended benefits are enhanced regulatory decision-making, improved adverse event analysis, accelerated drug approval processes and comprehensive safety monitoring. Its resources include FDA databases covering drug approval, prescribing information, adverse events and drug interactions. This data is third-party, and ToolUniverse bears no responsibility for its accuracy, completeness or continued availability.